The comment rules in the anthropic-sdk-typescript `CLAUDE.md` start from writing no comment by default. A comment that is needed stays at a line or two and states a non-obvious why. It never restates the code, narrates its history, records tracked work or notes what another SDK does. Public API does get a doc comment, which is updated along with any Markdown guide covering the feature when behavior changes. `README.md` receives no added documentation; its only documentation link is the one to the docs site.